**So I got "Stopped an OAuth request" in Claude Code for an MCP server, and there are a couple of URLs in it. I was about to email the people behind the last one, since that's where it ended up. Right people?**

Contact the owner of the first address. In both forms of this Claude Code message, the one naming a redirect destination and the one reporting more than 5 redirects, the address listed first is the one that sent the redirect. For `https://auth.example.com redirected it to https://other.example.com`, that is `https://auth.example.com`. Ask whoever runs it, such as the MCP server's operator, to remove or fix the redirect. Once that's done, try again from `/mcp`.